**Q: Our work week runs across the 31st this time. Does the payroll-prep skill in the Small Business plugin cut the paycheck in two?**

It keeps the pay period whole. The timesheet intake reference for the payroll-prep skill in Anthropic's Small Business plugin says that period boundaries matter most at month end. A week that straddles the 31st has hours in two different months for job costing, which is the tracking of labor against jobs, but the employee still receives one paycheck. The skill therefore tells Claude to leave the period intact and let the books sync handle dividing those hours between the two months.